An administrator who restricts plugin marketplaces on an SSH host might expect the hooks of plugins copied by Claude Desktop to stop, but they can keep running in remote sessions. Marketplace lists in the host's Claude Code managed settings, namely `blockedMarketplaces` and `strictKnownMarketplaces`, have no such effect on a copied plugin. The key that does stop its hooks when set on the host is `disableSideloadFlags`.